FlitIQ — FMCSA Carrier Intelligence, an MCP plugin for vetting U.S. motor carriers from Claude, provides seven tools. Its Claude marketplace listing gives them in this order:

```
flitiq_search_carrier
flitiq_get_safety
flitiq_get_insurance
flitiq_get_inspections
flitiq_get_crashes
flitiq_get_authority
flitiq_save_carrier
```

All of the names begin with `flitiq_`, and the plugin as a whole requires a FlitIQ Pro or Team subscription.